An intern joining a pet-adoption nonprofit has a month to build a first Claude-powered feature, and her mentor has been forwarding random links with no plan. She wants short examples to copy, something whole to deploy, and a structured way to learn.

Claude Platform has a resource for each need. The Claude Cookbook, at platform.claude.com/cookbook, holds code samples and patterns, which suits the short examples. Starter apps are deployable projects to build on, kept in the GitHub repository `anthropics/claude-quickstarts`, so she can begin from a working project. Interactive courses for mastering Claude are at academy.claude.com/courses.

One name could confuse her. Claude Code is an agentic coding assistant, so it is a tool she might use while writing the feature, and its documentation is at code.claude.com/docs.